"Can I just wipe these folders tonight?" asks a developer at a brewery, who is winding down the Amazon S3 bucket behind an internal Claude batch-notes assistant and sees plenty of files still in it.

The answer on Claude Platform is to wait. For customer-owned storage with Enterprise Frontier Safeguards (EFS, beta), the `slab/` and `media/` prefixes need to be empty before the storage destination is deleted. That check covers two places: the top of the bucket, and the same prefixes under `safeguards-data/`.

Most of those objects go away with no action. They leave a few days after the retention period ends for the last data that was sent to the bucket. Wiping them early loses data, and Anthropic gives no warning when that happens. The developer should work out when the final data's retention period ends, allow a few more days, and then list all four locations.